An office manager at an architecture practice has a finished legal request and a shortlist of law firms. Now the firms have to be invited, and he wonders whether the invitations can go out from the practice's own email or must travel some other way. He also wants to know where the hiring of the chosen firm is made final.

With the Lumnia plugin for Claude, which handles legal requests and law firm proposals, there are two routes for invitations. They can be sent through Lumnia, or through the user's connected mail tool, such as Outlook. The mail route carries a condition: it is used with the user's approval. The manager can therefore approve sending through the practice's connected Outlook, or let the invitations go through Lumnia. The engagement itself is confirmed in Lumnia.